**Q: My history contains `role: "system"` messages, and when the router picks Claude Opus 4.7 the call fails. Should I delete them from the database?**

Keep them stored. Only select Claude models accept messages with `role: "system"`, and Claude Opus 4.7 is one that rejects them with a 400 error.

The fix belongs in the code that picks the model, such as your router, which should build each request for its target. For a model that doesn't accept system messages, leave them out of that request. If they carried instructions or tool changes the model needs, move those into the request's top-level system prompt and tools. The stored history stays intact for the moment the conversation returns to a model that accepts those messages.